**Retry handlers, background workers, and subagents as fallback gaps**

Retry handlers, background workers, and subagents are three kinds of code that can send a Claude API request without fallback, the mechanism that retries a refused request on another model. A request sent that way skips the fallback, and its refusal comes back even though the application has fallback set up. Check all three when a response with `stop_reason` set to `refusal` turns up unexpectedly.